Jonas's dashboard of Claude project activity worked until he added a per-member breakdown. Now the request fails with a 400, and it still carries the `order_by=project_id` that he had hard-coded.

That combination is rejected by Get Project Usage, the beta Claude API endpoint `GET /v1/organizations/analytics/projects` (Claude Enterprise plan, `read:analytics` key scope, new projects experience). Sending `order_by=project_id`, or sending `order` without `order_by`, returns 400 when the request also has `group_by[]` or a filter on `rbac_group_id` or `user_id`. He fixes the dashboard by dropping both sort parameters from the grouped request.

The `order_by` parameter names the sort field and supports three values: `project_id`, which is the default, `attributed_list_price` and `estimated_overage_spend`. The two monetary fields can be used only with `starting_date`, which opens a date range. Any unsupported value also returns 400.